Before launch, the developer of a sports-league stats bot reads that Claude Fable 5.1 sometimes makes tool calls one at a time, and wonders whether her bot needs a workaround. A typical request reads: "Get the standings, the fixture list and the injury report." Each item maps to a lookup tool.

She probably needs no change. When a request names several things to fetch, Claude Fable 5.1 usually issues those tool calls in parallel, meaning several `tool_use` blocks in one response.

The one-call-per-turn pattern is the exception. It appears in coding and computer-use loops (custom coding agents, bash-and-editor harnesses, computer use), where the next independent calls are implied by the task and not spelled out. Her requests list every item explicitly, so they fall under the usual case. Her client should therefore be ready to answer several tool calls at once.